**Q: What's on the to-do list at the end of the ip-legal C&D triage memo?**

When the cease-desist skill in Anthropic's claude-for-legal ip-legal plugin triages a cease-and-desist (C&D) letter you received, its memo ends with a checklist headed "Immediate actions". It has five items: whether a legal hold was issued, whether the matter was created in the log, which counsel was assigned, whether insurance was tendered, and who received the internal escalation and when. In the template it appears as follows:

```markdown
- [ ] Legal hold issued — [yes/no]
- [ ] Matter created in log — [yes/no/TBD]
- [ ] Counsel assigned — [who]
- [ ] Insurance tendered — [yes/no/N-A]
- [ ] Internal escalation — [who/when]
```